A greenhouse automation startup has a folder that teaches Claude to summarize sensor readings. So that teammates can run it without setup, the author typed the sensor dashboard's password into the bundled script and committed everything to the shared repository.

In enterprise vetting of Agent Skills, which are directories of instructions and scripts for Claude, hardcoded credentials are a High concern. An API key, token or password placed in a Skill's files or scripts becomes exposed in two places: Git history and the context window.

The fix is to take the password out of the Skill and have the script get it from an environment variable or a secure credential store. Credentials should never appear in Skill content, whether in a script or in `SKILL.md`. Verifying that none are present is its own step on the review checklist that precedes deployment.